**`getEnvelope` for reading one contract**

`getEnvelope`, in the singular, is the DocuSign MCP tool that the contract-review skill in Anthropic's Small Business plugin uses to open a specific contract. Claude calls it with the `envelopeId` of the chosen envelope to get the full envelope details, and then downloads the document for reading. It differs from `getEnvelopes`, the plural tool, which lists envelopes and returns the `envelopeId` values among its fields.